**Briefing: Questions and Answers on Aurora for Consilio**

*What is Aurora?*
It is a connector offered through the Claude marketplace that opens a user's Consilio data to Claude, covering engagement, document and other data. With it, Claude can search Consilio matters, documents and more.

*Can Claude modify Consilio records through it?*
No. Aurora is a read-only connector.

*Which tools does it include?*
There are four: searchMatters, searchWorkspaces, searchDocuments and searchTickets. Each name begins with "search," which is consistent with the connector's read-only design.

*What are AI-powered investigations?*
The Claude marketplace listing uses this term for Claude's ability, through Aurora, to trace an answer across Consilio matters, workspaces and documents without leaving one conversation. The listing attributes two behaviors to these investigations: "automatically narrowing ambiguous queries to the right context and citing a direct source URL on every record."

*How can a user tell where a result came from?*
By the listing's account, every record is cited with a direct source URL.

*Whose data can appear in a response?*
The listing says that all responses are limited to material that the user is already entitled to see on the Consilio web products. On that description, an investigation that crosses several matters and workspaces still returns only what falls within the user's existing entitlements.